An operations manager at a manufacturing group is about to see one pilot agent turn into many, spread over several plants. He is accountable for the rules the agents run under, for seeing what they are doing, and for what they cost. His teams build on Azure, and he wants them trained on keeping all of this in hand as usage grows.

He can point them to "Claude in Microsoft Foundry: Building agents for production", an on-demand webinar on claude.com. One of its learning goals is applying three kinds of controls, namely governance, observability, and cost controls, to manage production deployments at scale. The session concerns Claude models in Microsoft Foundry, where they are generally available and billed through Azure. Its intended viewers are developers and architects who are past experimentation, so his engineers are the natural audience.